**Why a plugin that works in Claude Code can behave differently on claude.ai**

Claude apps don't all load the same plugin components, so an author who checks only one app can miss gaps. Agents and hooks, for example, load in Cowork and Claude Code, and chat ignores them without an error, except in a conversation with the unified Claude experience, which combines chat and Cowork. The practice that catches such differences is testing the plugin on each surface its users will use. If the audience spans Claude Code, claude.ai and Cowork, the plugin folder gets tested in all three.